Priya runs a small tutoring company whose homework helper is built on Claude Managed Agents. Every practice run she does while testing creates another session, and after a week her account holds dozens of throwaway ones. She has been keeping a spreadsheet of the ones to ignore, but she would rather have them gone.

The Claude API has a beta endpoint for this, Delete Session. It is an HTTP `DELETE` request to `/v1/sessions/{session_id}`, where the last segment is the ID of the session to remove:

```bash
curl https://api.anthropic.com/v1/sessions/$SESSION_ID \
    -X DELETE \
    -H 'anthropic-version: 2026-10-21' \
    -H 'anthropic-beta: managed-agents-2026-04-01' \
    -H "Authorization: Bearer $ANTHROPIC_API_KEY"
```

The deletion is permanent, so Priya checks each ID against her spreadsheet before she sends the request. The call removes the Managed Agents session for good.